**Can Cowork Memory help decide what to work on next?**

It has a skill for that, named `make-plan`. Within the Cowork Memory plugin, which gives Cowork persistent memory across sessions, `make-plan` creates a work plan using memory context from past sessions. The Claude marketplace listing says it should be used when the user says "make a plan", "what should we do next", "plan this out", "give me a roadmap" or "help me prioritize". Asking what to work on next matches the second of those phrases closely.